The `precondition` parameter of `memories.update` is how Claude Managed Agents memory stores (public beta) offer optimistic concurrency, meaning a write is checked against the state that the caller last read. It is built for read, modify, write-back flows on memories, the text files in a store. `content_sha256` is the only supported type, and the value is an object with two keys. With `client.beta.memory_stores.memories.update` in the Python SDK, the argument looks like this, where `mem` is the previously read memory:

```python
precondition={"type": "content_sha256", "content_sha256": mem.content_sha256}
```

A mismatch returns `409` (`memory_precondition_failed_error`).